**Q: I asked Claude to "write a short story about a character who discovers a hidden talent". That seems clear enough to me, so why can't I predict what comes back?**

The prompt names a premise but settles very little else, so Claude can take it in countless directions. It sets no length, which means the story might be 200 words or 2,000 words. It doesn't mention the cast, so there might be one character or five. Tone is open as well: the story might focus on comedy or on drama. Without guidance on these points, you are rolling the dice on the result. To narrow the range, add guidelines such as "keep under 1,000 words" and "include at least one supporting character".